**Q: Isn't `medium` just `medium` regardless of model? I was going to copy my effort config from Opus 5.5 to Opus 5.6 and skip the benchmarking.**

The names match, but the behavior doesn't. Effort, set with `output_config.effort` in the Claude API, controls how much the model thinks, and a given level yields a different amount of thinking on Claude Opus 5.6 than on Claude Opus 5.5. Your earlier measurements therefore don't settle which level is right now.

Run a sample of your real tasks at several levels, starting from the default of `medium` and including `low` in the comparison. For each level, record three things: the quality of the results, the tokens used, and the cost per task. Choose the level from those numbers.